**Our rule is that every Claude Platform on AWS action gets a workspace ARN, no bare wildcards. Are there actions where that doesn't work?**

`ListWorkspaces` and `CallWithBearerToken` both need `"Resource": "*"`. `ListWorkspaces` is account-scoped, and putting a workspace ARN on an account-scoped action has no effect. `CallWithBearerToken` is an authentication-layer action with no route of its own, so it doesn't bind to a workspace ARN. Grant it whenever the principal authenticates with an API key. The two can share one Allow statement:

```json
{
  "Effect": "Allow",
  "Action": [
    "aws-external-anthropic:ListWorkspaces",
    "aws-external-anthropic:CallWithBearerToken"
  ],
  "Resource": "*"
}
```

Actions such as `aws-external-anthropic:CreateInference` can stay on workspace ARNs in a separate statement.